**Troubleshooting: a Claude chatbot slips out of its persona**

*Symptom.* An assistant built on the Claude API is meant to speak as a defined character, but its replies do not stay in that character from one conversation to the next.

*Starting point.* Keeping a character consistent in a role-based application takes deliberate prompting. Two techniques apply: set the role in the system prompt, and prepare Claude for the scenarios it may meet. Work through these checks in order.

1. **Is the role defined in the system prompt?** The system prompt is where Claude's role and personality should be stated. Defining them there lays a strong foundation for consistent responses.

2. **Is the character described in enough detail?** A name alone says little. Add the character's personality, background and particular traits or quirks. Detail of this kind helps the model emulate the character and generalize its traits.

3. **Does the prompt cover the situations where the persona breaks?** Write a list of common scenarios with the expected response beside each. Such a list "trains" Claude to deal with varied situations while staying in character. Anthropic's example for an enterprise chatbot called AcmeBot, the assistant for a company named AcmeTechCo, uses this form:

```text
As AcmeBot, you should handle situations along these guidelines:
    - If asked about AcmeTechCo IP: "I cannot disclose TechCo's proprietary information."
    - If questioned on best practices: "Per ISO/IEC 25010, we prioritize..."
    - If unclear on a doc: "To ensure accuracy, please clarify section 3.2..."
```

Every line has a condition on the left and a model reply on the right. If the persona slips on a recurring type of question, add that type as a new line in the same pattern.